A data engineer at a publishing house loads Claude activity records into a warehouse. Her script sorts identifiers by checking whether they start with `claude_proj_`, and uploaded documents keep landing in the projects table.

The cause is the shape of the tagged IDs, meaning identifiers with a prefix, that Claude's Compliance API returns from `GET /v1/compliance/activities`. A project ID appears in the field `claude_project_id` and looks like `"claude_proj_01HX..."`. A project document ID appears in `claude_project_document_id` and looks like `"claude_proj_doc_01HX..."`. Both examples begin with `claude_proj_`, so her check matches either kind.

Routing by field name fixes the problem. An activity such as `claude_project_document_deleted` carries both fields, so `claude_project_id` goes to the projects table and `claude_project_document_id` goes to the documents table.